**Keeping the environment key out of a spawned sandbox**

An agent's commands can read the worker's environment variables, and the environment key gives access to every session in a Claude Managed Agents (beta) environment. A spawn script, the script that starts each self-hosted sandbox, therefore leaves the key on the host. Inside the sandbox, the work item's secret is the credential the worker uses. Whichever launcher you choose, `docker run --rm` with `-e` flags or a replacement, don't hand over the whole environment. Pass just `ANTHROPIC_SESSION_ID`, `ANTHROPIC_WORK_ID`, `ANTHROPIC_ENVIRONMENT_ID`, `ANTHROPIC_BASE_URL`, and `ANTHROPIC_WORK_SECRET`.